Layout-planning software for model-railway hobbyists runs on the desktop and has just received the redirect from a Claude login. The developer must decide whether the program or the company's server does the remaining work.

With Sign in with Claude (beta) completed on the device, the app's client type decides. Three steps remain: exchanging the code for an ID token, validating that token, and creating or linking the account.

* **Public client**, which has no client assertion: the program does all three itself.
* **Confidential client**: the back end does them. The program sends it four values: the code, the code verifier, `nonce` and the redirect URI. The back end returns the product's own session in the response body, not as a cookie.

Under either type, the program checks the callback's `state` and `iss` on the device first.